Keeping an agent fitted to a whole workflow, not to single cases, depends on grouping failures before making any patch, according to Anthropic's forward deployed engineering team. The team typically tackles whichever failure mode occurs most often ahead of whichever case failed last. Modes of this kind include picking the wrong tool or halting before the output has been verified. To find such groups across many agent trajectories and expert comments in the hillclimbing loop, teams use Claude Code.